First wrap the code, then give customers a UI: that is the two-step route for putting a Claude support chatbot into real-time use. The wrapper exposes the chatbot's code over HTTP, and the web interface lets people talk to the agent. These steps are needed because Python functions called inside Streamlit, the form Anthropic's example chatbot takes, are not what real-time deployment runs on. What it requires is an API service.